Choosing what to test next can draw on the last three in vivo results in Benchling together with recent FDA guidance. Finding which of the top five Benchling programs show the strongest early efficacy signals means aggregating their results and comparing them with industry benchmarks. Claude handles these requests, called recommendations and portfolio insights respectively, as example uses of the Benchling integration.